`blocked-tool` is a rule of Claude Code's `hipaa-default` mod, a built-in plugin for organizations under HIPAA, and lives in `hooks/rules/blocked-tool.ts`. It hooks the `tool.check` event where `ceiling` is `deny`, the value that marks a blocked or denied tool. The rule refuses the call of a person's mod or a built-in mod, by any road, and the call of a settings `mcp_tool` hook not known as the organization's. Its refusal names the tool. A refused hook is skipped while the call it guards goes on.